Once a Claude product restricts what end customers can send or see, that restriction needs upkeep. The builder screens incoming requests and outgoing replies, looks for workarounds, tests the limit by trying to break it, monitors it, and fixes the gaps that appear. Anthropic groups these five practices as the guardrails that keep limits working for a non-promptable offering, alongside the guardrails that limit output and those that limit instructions.